The social-content-engine skill in Anthropic's small-business plugin has a fallback for owners who have not connected Shopify: it uses the owner's photo folder plus whatever the brief states. The skill describes this as a complete path whose cost is an upload and a typed price. It sets one condition, which is that the typed price needs confirming out loud with the owner before anything publishes.